**The `Anthropic\Bedrock` namespace in PHP**

`Anthropic\Bedrock` is the PHP namespace whose `Client::fromEnvironment()` method returns a client for Claude on Amazon Bedrock (`bedrock-runtime`). Its `messages->create` method takes the named arguments `maxTokens`, `messages` and `model`. This call uses the global endpoint:

```php
<?php

use Anthropic\Bedrock;

$client = Bedrock\Client::fromEnvironment();

$message = $client->messages->create(
    maxTokens: 256,
    messages: [
        ['role' => 'user', 'content' => 'Hello, world']
    ],
    model: 'global.anthropic.claude-opus-4-6-v1',
);
```

Passing `'us.anthropic.claude-opus-4-6-v1'` selects the US regional endpoint instead. Models numbered 4.6 or lower don't support API version `2026-10-21` on Bedrock, and the latest SDK sends it by default, risking a 400 error. Pin an earlier SDK version.